**Why a conversation that used the sandbox can't be shared**

An Enterprise member using Claude's merged chat and Cowork experience may be unable to share a conversation after Claude ran code or worked with files in its cloud sandbox. Such conversations depend on two organization settings at once, and the stricter one wins, so a single one being off blocks sharing. An admin has to enable both Share chats and Share cloud sessions.